A volunteer building a sign-up site for a running club has a server that starts and a page that loads, yet the page never gets the member list. The Debugging Guide (`prompts/DEBUGGING_GUIDE.md`), written for the coding agent in the archived `anthropics/riv2025-long-horizon-coding-agent-demo` repository, calls this an integration issue and separates two cases.

If the frontend can't reach the backend, the guide advises checking the CORS configuration, which sets the allowed origins, and verifying the frontend and backend ports. It also says to test the endpoint with curl first and to check the Network tab for the exact error.

If data isn't displaying, the advice changes. Log the API response in the frontend, check that the data structure matches expectations, and verify that async operations complete. Deciding which case applies tells the volunteer which list to work through.